A plugin calling `$.telemetry` in Claude Code learns why a rule-breaking entry failed, because its promise rejects with the reason named. That behaviour comes from a hook answering `{ deny }` along with the reason. A valid entry gets a different answer, `{ value }`, after it has been checked and its row queued. Both answers are given by the hooks that the `telemetry` mod, a plugin shipped inside the CLI, registers on `telemetry.log` and `telemetry.mark`, which sit below the gate that filters callers.